Confining a Claude Managed Agents session on self-hosted hardware involves three questions: which paths its processes may open, whether the Linux kernel must enforce those paths, and which network requests may leave. The OpenShell quickstart in anthropics/claude-quickstarts (directory `managed-agents/self-hosted-sandboxes/openshell`) answers each with one part of a single file. Paths go under `filesystem_policy`, kernel enforcement under `landlock`, and network rules under `network_policies`. Together those three parts make up the demo's `policy.yaml`, which NVIDIA OpenShell enforces.